# How to connect a Claude apps gateway to your identity provider

The Claude apps gateway signs Claude Code users in through your identity provider (IdP). Registering an OAuth client there is one of three jobs in running a gateway; the others are deploying it as a container (Kubernetes and Cloud Run are examples) and operating it afterward. The `oidc.*` settings below go in `gateway.yaml`, the file the gateway loads when it boots.

**1. Confirm that the IdP qualifies.** Okta, Microsoft Entra ID, Google Workspace, Keycloak, Dex, PingFederate and any other IdP compliant with OpenID Connect (OIDC) will work, given three things:

- It publishes `/.well-known/openid-configuration`, and does so over HTTPS in production.
- It supports the authorization-code flow.
- It puts `email`, and optionally `groups`, in the id_token. Serving them from the userinfo endpoint is also acceptable once you set `oidc.userinfo_fallback: true`.

**2. Create the application.** Make it a confidential OAuth/OIDC web application and give it a single redirect URI, `https://<gateway>/oauth/callback`.

**3. Assign access.** Attach the application to the users or groups who are meant to use the gateway.

**4. Pick the gateway's credential.** The gateway proves its identity to the IdP with the client secret from the registration. If your IdP works with certificate credentials instead, upload a certificate to the registration and the gateway authenticates with that.

**5. Handle any special cases.**

| Situation | What it requires |
|---|---|
| The OIDC issuer is a loopback address | `CLAUDE_GATEWAY_ALLOW_LOOPBACK=1` |
| The IdP rejects Proof Key for Code Exchange (PKCE) | `oidc.use_pkce: false` |
| You run a private PKI | `oidc.ca_cert_pem` |

Skip any row that doesn't describe your environment.